**What the Enterprise Admin Console configures**

The Enterprise Admin Console, hosted by Anthropic and used in a browser, sets the same Claude Desktop 3P configuration keys as MDM and bootstrap delivery, apart from its own limitations. The settings are under **Organization settings > Desktop 3P**, on seven pages: **Connection**, **Capabilities**, **Connectors**, **Telemetry & updates**, **Limits**, **Appearance**, and **Plugins**.